**Timeline: a new advisor and a new client with the Claude for Financial Advisors plugin**

The skills in Anthropic's Claude for Financial Advisors plugin each help with one task at a particular moment of advisory work. This illustrative sequence follows four of them in the order a newly hired advisor might meet them.

**Stage 1: the advisor joins.** Advisor onboarding connects the firm's tools and automatically runs the first meeting prep. Anthropic's claim is that this helps a new advisor become productive on day one instead of week three.

**Stage 2: a prospect shares information.** Prospect intake organizes what the prospective client provides into three documents: a summary, an analyst handoff and a what-to-expect memo. The first meeting can then start with the basics already in place.

**Stage 3: a later meeting approaches.** Once the prospect has become a client, Pre-meeting prep gathers material from connected systems into a single brief for the advisor's review. That material includes holdings, recent account activity and open items left from prior meetings.

**Stage 4: the meeting ends.** From the transcript, Post-meeting notes and follow-up generates a client summary, a recap email and CRM tasks in one pass, instead of the advisor doing each by hand after the call. Client communications remain subject to human review and approval.

**Over the longer run.** Anthropic says that when Claude handles administrative tasks like meeting prep, follow-up drafts and pipeline review, advisors can spend more of their time serving clients. It adds that practices can expand their customer base and offer more services, such as tax, estate, insurance and retirement planning.